# Review comments on a Claude Code cost-control plan

The plan under review covers a company where some developers sign in with a Claude Enterprise plan and others through the Claude Console. Each developer is metered according to the method they authenticated with.

> "Manage all spend limits in the Console."

Split this item. Enterprise plan spend is managed on claude.ai, with limits at **Organization settings > Usage** (claude.ai/admin-settings/usage); the same holds for Teams plans. The Console side uses the organization's spend limit plus workspace spend limits, and its cost and usage reporting is in the Console too.

> "Claude Code won't affect our API rate limits."

Please revise. For most Console organizations, traffic in the automatically created "Claude Code" workspace counts toward the overall API rate limits. Add a task to set a rate limit for that workspace on the Console's Rate limits page.

> "Finance will map spend to cost codes by hand."

First check whether the Enterprise plan is eligible for project tags, which track spend by cost code.

> "Configure `modelPricing` once during rollout."

`modelPricing` (Claude Code v2.1.242 or later) makes Claude Code report costs at contracted rates. Name the delivery channel, which must be a form of managed settings: server-managed settings, an MDM policy, `managed-settings.json`, or a policy helper. Also assign someone to update the values when the contract changes.

> "After that, every price developers see will be exact."

Two corrections. The cost figures are estimates even at configured rates, and the `/model` picker continues to show list prices per million tokens.